Since scaling his support agent to three servers, Felipe has seen stored conversations come back shuffled, with an answer appearing before its question. On one server this never happened.

His app uses the S3 reference adapter for `SessionStore` in the Claude Agent SDK for Python. That adapter writes a new part file for each `append()` and rebuilds the transcript in `load()` by sorting the parts. The ordering comes from the client-side wall clock, meaning the clock of the machine doing the writing. When multiple instances write to a session and their clocks differ by more than 1 second, `load()` may return results out of order.

Felipe has two remedies. He can keep the servers' clocks synchronized with NTP, or he can arrange for each session to have a single writer.